**Recipe cards in Claude**

Recipe cards are formatted recipes that Claude can display in the Claude apps when a user asks about recipes. They are easier to follow than a block of text and offer several controls. The user can change the number of servings, change the units of measurement, or click "Get cooking" to launch a step-by-step interface that walks through the recipe. Recipe cards require web search to be enabled and are available on web and desktop only. On mobile (iOS and Android), Claude provides the recipe as text in the conversation.